A web editor at a regional news site wants more than a one-time report. She plans to follow things over months, note the edits her team makes, and move data out when needed. Reading through a plugin's page before adding it to Claude, she looks for tool names that touch on watching, recording and exporting.

OpenRush, a Claude marketplace plugin for SEO and competitor analysis with live search data, lists three monitor tools: `create_monitor`, `list_monitors` and `get_monitor_history`. Its tool list also includes `log_change`, `export_dataset` and `describe_capabilities`. Together these are six of the 24 tools that OpenRush lists. The listing's description names rank tracking among the plugin's areas and calls it useful for "tracking your website traffic over time." To proceed, she uses the "Add to Claude" button on the OpenRush page.